**Will returning tool output break the cache when thinking is on?**

*My agent loop on the Claude API runs many tool calls in a row with thinking enabled. Each time I send a result back, it goes in a user message. Does that invalidate my prompt cache?*

It doesn't, provided those user messages contain only tool results. In that case the cache remains valid, and the thinking blocks (Claude's earlier reasoning) that you pass back are cached with the other request content.

Other user content, such as typed text, depends on the model. Claude Opus 4.5 and later Opus models, Claude Sonnet 4.6 and later Sonnet models, Claude Haiku 5.5, and all Claude Fable and Claude Mythos models keep the cache valid by default. On other models, such content invalidates it.